**Code review: the `support_routes` dictionary**

Under review are two entries from the Python routing example in the Claude Cookbook recipe "Basic workflows" (December 19, 2024), where a model call chooses a specialized prompt for each support ticket. The "billing" and "account" entries are omitted here.

```python
support_routes = {
    "technical": """You are a technical support engineer. Follow these guidelines:
    1. Always start with "Technical Support Response:"
    2. List exact steps to resolve the issue
    3. Include system requirements if relevant
    4. Provide workarounds for common problems
    5. End with escalation path if needed

    Use clear, numbered steps and technical details.

    Input: """,
    "product": """You are a product specialist. Follow these guidelines:
    1. Always start with "Product Support Response:"
    2. Focus on feature education and best practices
    3. Include specific examples of usage
    4. Link to relevant documentation sections
    5. Suggest related features that might help

    Be educational and encouraging in tone.

    Input: """,
}
```

**Keys.** The full dictionary has four lowercase keys: "billing", "technical", "account" and "product". Lowercase matters because `route` computes `extract_xml(route_response, "selection").strip().lower()` and uses the result to index `routes`. Each ticket in the loop is handled by `response = route(ticket, support_routes)`.

**Template.** Both entries, like the two not shown, run in the same order: role statement, five numbered guidelines, a tone or style line, and a trailing "Input: " label.

**First guideline.** It always fixes the reply's opening words. The omitted routes use "Billing Support Response:" and "Account Support Response:".

**Where the two differ.** The technical engineer solves a problem through exact steps, system requirements when relevant, workarounds, and an escalation path when needed. The product specialist teaches instead, with best practices, usage examples, documentation links and related features, in an encouraging voice.